Someone who is not a lawyer and who screens an invention disclosure is meant to find a set notice at the end of the resulting memo, saying what the memo is and who makes the filing decision. Having access to an attorney does not remove it, since the trigger is the non-lawyer role, "with or without attorney access." This instruction to Claude is called the non-lawyer gate, and it belongs to the `/invention-intake` skill of the ip-legal plugin, published in Anthropic's claude-for-legal repository on GitHub.